Nonprofits on a Claude Team or Enterprise plan receive a set of skills and connectors for fundraising, marketing, hiring, and board support without paying anything extra for it. Installation happens automatically for these organizations. What they receive is the Claude for Nonprofits plugin, whose changelog entry states that it is added "at no additional cost."